Cowork has tools that let it gather context from three places: a user's existing tools, their browser, and their documents. Anthropic describes Cowork as the mode of Claude that goes beyond chat to delegate real, multi-step work. The company's Cowork team walks through these context-gathering tools in "Cowork Workshop: Foundations", a one-hour webinar available on demand.